**Mailtrap as an MCP Server for AI Assistants**

The Claude marketplace on claude.com lists a plugin named Mailtrap, summarized there as "Send emails and manage templates using Mailtrap." The plugin is tied to Mailtrap.io, which the listing describes as a comprehensive email platform that helps developers and teams test, debug and deliver emails safely. According to that description, the platform offers two kinds of service: email testing, which it calls the sandbox, and email delivery.

The plugin is an MCP server, where MCP stands for Model Context Protocol. It gives AI assistants three abilities. The first is sending emails through Mailtrap's delivery API. The second is testing emails in Mailtrap's sandbox environment. The third is managing email templates, which covers creating, updating, deleting and listing them. The first two abilities match the two services of the platform: the delivery API belongs to delivery, and the sandbox environment belongs to testing.

An assistant reaches these abilities through named tools. Sending is handled by a tool called `send-email`. Template management is divided among four tools, one for each operation:

- `create-template` creates a template.
- `list-templates` lists templates.
- `update-template` updates a template.
- `delete-template` deletes a template.

Together, `send-email` and the four template tools correspond to the two activities named in the plugin's one-line summary, sending emails and managing templates.